**A shared header set that breaks memory store calls**

Suppose a hand-written HTTP client for Claude Managed Agents (beta) puts `managed-agents-2026-04-01` on every request, then adds a second beta value for memory stores. Those memory store requests come back with a 400, since the endpoints reject having both beta headers. The fix is to swap rather than stack: drop the general Managed Agents value on memory store requests and send only `agent-memory-2026-07-22`. SDK users get this value set for them on calls under `client.beta.memory_stores.*`.